**Migrating off the direct Claude API: where do we keep everything we trace today?**

*Our apps use Anthropic SDK OpenTelemetry spans for Messages calls and for Managed Agents. Leadership wants us to run through a cloud provider, and I don't want gaps in the dashboards.*

Two cloud offerings match the Claude API here: Claude Platform on AWS and Claude Models on Google Cloud (Anthropic managed). On each, SDK tracing is Available for the Messages API and for Managed Agents, on all models, which is the same support you have now.

Check the exact product name before committing. Amazon Bedrock, Amazon Bedrock (bedrock-runtime), Claude Models on Google Cloud (Google managed), and Microsoft Foundry list SDK tracing for the Messages API on all models, without a Managed Agents entry.